**The `questions` paths in the Zoom Events API**

Two `questions` paths hold registration questions in the Zoom Events API, one for the whole event and one for each ticket type. At either level, GET lists the questions and PUT updates them. The Events reference in the partner-built Zoom plugin for Claude groups all four operations under the Ticket Types tag.

```
GET /zoom_events/events/{eventId}/questions
    getRegistrationQuestionsForEvent
PUT /zoom_events/events/{eventId}/questions
    updateRegistrationQuestionsForEvent
GET /zoom_events/events/{eventId}/ticket_types/{ticketTypeId}/questions
    getRegistrationQuestionsForTicketType
PUT /zoom_events/events/{eventId}/ticket_types/{ticketTypeId}/questions
    updateRegistrationQuestionsForTicketType
```